**The Claude Science icon on my Mac has a line through it and macOS says the application isn't supported. Can I just grab the right version?**

No, there's no download to switch to. A crossed-out icon, or a macOS message that the application isn't supported, means that this copy of the Claude Science desktop app was built for the other kind of Mac and can't run on yours. The app is no longer offered for download, because the standalone desktop app has closed and Claude Science is now in Claude. Access to the standalone app ended on December 16, 2026 (January 8, 2027 for Enterprise). Saved work isn't deleted when access ends, and you can add it to Claude at claude.ai/move-claude-science.